SEP-2243, the Model Context Protocol proposal created on 2026-02-04 that mirrors JSON-RPC fields into HTTP headers on the Streamable HTTP transport, includes validation among its implementation requirements. Both sides, client and server, must validate header/body consistency. In practice this means headers such as `Mcp-Method` and `Mcp-Name` have to agree with the `method` and `params.name` or `params.uri` values in the request body. The proposal is Final, and the current MCP specification is authoritative for later changes.